The instrument-data-to-allotrope skill, found in Anthropic's bio-research plugin, gives Claude an instruction for the moment a user provides an instrument file: check whether the allotropy library supports it before falling back to manual parsing. The skill adds a warning about its own main conversion script. The auto-detection in `scripts/convert_to_asm.py` covers only a subset of allotropy vendors, so allotropy's full vendor list is wider than what the script recognizes.